While tracing traffic from his team's terminals, Arjun, a site reliability engineer, notices Claude Code calling a model ID that begins with `global.`. He had assumed every request on the Amazon Bedrock Invoke API would use a regional prefix such as `us.` or `eu.`.

Claude Code can hold a session on an older version under a regional prefix, but requests can still reach a `global.` inference profile. Examples include:

- A user or a settings entry selects a later model version by its Anthropic model ID.
- The account lists Opus 5.5 and 5.6, or Sonnet 4.5 and 5.6, only under `global.`.
- The startup model checks time out and the prefix isn't an EU or Asia Pacific one.

To control the prefix in terminal sessions, Arjun pins a model ID that carries the prefix he wants:

```bash
export ANTHROPIC_DEFAULT_SONNET_MODEL='us.anthropic.claude-sonnet-4-6'
```